**Ruby 3.1 as the SDK's minimum version**

Ruby 3.1 became the oldest version that the Anthropic Ruby SDK supported on 2025-04-08, through a breaking change in release 0.1.0-alpha.1. Several more changes in that alpha were flagged as breaking: objects in multipart encoding were encoded as JSON, `Stream`s could be iterated with `for item in stream`, Sorbet type definitions used tagged enums, and the error hierarchy became flatter.